The Tearsheets skill of the S&P Global Plugin, which generates one-to-two page company documents in Word, supports four audience types. Equity Research yields an investment thesis snapshot for buy-side/sell-side analysts. Investment Banking / M&A yields a company profile in transaction context. Corporate Development yields an acquisition target profile for internal strategic teams. Sales / Business Development yields client meeting prep for commercial teams.